**Moving from images to PDFs with Claude on Amazon Bedrock**

Developers who already send images to Claude on Amazon Bedrock will find that sending a PDF follows a similar process, with a few changes to the message structure. The main one is the content key: a PDF does not go inside an `"image"` object. It goes inside a `"document"` object, as this Python snippet shows for the file `earth.pdf`:

```python
with open("./earth.pdf", "rb") as f:
    file_bytes = f.read()

pdf_block = {"document": {"format": "pdf", "name": "earth", "source": {"bytes": file_bytes}}}
```